**The six steps of retrieval-augmented generation with Claude**

Retrieval-augmented generation (RAG) lets Claude answer questions from your own documents rather than only from its general training knowledge. The application finds the passage most relevant to a question and includes it in the prompt. A complete RAG pipeline has six steps:

1. Chunk the source text.
2. Generate an embedding for each chunk.
3. Store the embeddings in a vector database.
4. Embed the user's query.
5. Find the stored embeddings most similar to the query.
6. Build a final prompt that combines the question with the retrieved chunk.

Chunking comes first: the source document is broken into manageable pieces. A company report with a Medical Research section and a Software Engineering section could become two chunks, one per section. In the second step, an embedding model converts each chunk into an embedding, a list of numbers that represents the text.

Those lists of numbers need a suitable home. A vector database is a specialized database optimized for storing long lists of numbers, comparing them and searching through them. The pipeline writes the normalized embedding of each chunk, scaled to a magnitude of 1.0, into that database.

Step five is the retrieval itself. Once the user's question has its own embedding, the application asks the vector database which stored embedding lies closest to it. The database measures closeness with cosine similarity, which is the cosine of the angle between the two vectors. The chunk behind the closest embedding is the one that goes to Claude in step six, alongside the question.